**An action that ends one refusal and may not end the other**

One action on the claude.ai Security posture page lifts the refusal tied to a comment hidden from the organization, but the price is permanent loss of that comment and the end of the attestation if it was still in effect. Applied to the message about a comment that couldn't be loaded, the same action may achieve nothing, and all attestations can go on showing the message. The action is **Clear attestation**, and neither message calls for it as a first step.